**Q: I'm new to Anthropic's claude-cookbooks repo on GitHub. Is there anything in it about getting Claude to answer from my own domain material, and what does it include?**

Yes. Look at the Retrieval Augmented Generation (RAG) cookbook, which lives at `capabilities/retrieval_augmented_generation` in the claude-cookbooks repository. Its purpose is to teach how to enhance Claude's capabilities with domain-specific knowledge using RAG. The folder has three parts. `guide.ipynb` is the main tutorial notebook. The `data/` folder holds data files for examples and testing. The `evaluation/` folder contains evaluation scripts that use Promptfoo, an evaluation tool, and the instructions for running them are in `evaluation/README.md`.